**The platform with one advisor API instead of two**

Three platforms offer the advisor tool, which lets an executor model seek guidance from a higher-intelligence model mid-generation, and all three offer it in beta. On the Claude API and on Claude Platform on AWS, it is available through both the Messages API and Managed Agents. The third has Messages API availability only, with no Managed Agents availability listed for the advisor. That third platform is Claude Models on Google Cloud (Anthropic managed).